`$runner->pushMessages()` is how PHP code takes control of tool results in the Claude SDK's beta tool runner. Calling it flags the runner's state as mutated, so the runner skips its automatic append for that turn. The method matters because the PHP runner has no callback for altering the `tool_result` block it generates. Extra fields such as `cache_control`, used for prompt caching, therefore require building the result in application code and pushing it.